Omar builds a harness that compares his new implementation with the old one, runs it, and sees every single case fail. He is about to start tearing the new code apart.

The Claude Code Migration Kit advises looking at the harness first. In Step 6 of Run 1 (toml 0.10.2, Python to TypeScript, 2026-06-10), the parity referee, which compares the port's output with the live original's, shipped 2 bugs before the port showed any. One was whitespace differences in the comparator. The other was JSON.stringify silently converting NaN and -Infinity to null. The lesson now in the kit's README is to debug the referee before believing its verdicts, because 12/12 "diverge" usually means a broken referee, not a broken port. The run's final result was 12/12 byte-identical after JSON normalization.